**Debugging a slow first reply. What are the phases between my `user.message` and the end of the turn in Claude Managed Agents?**

There are five. In Claude Managed Agents (beta), a session is a running agent instance, and sending it a user event starts this sequence:

1. A sandbox is provisioned, built according to your environment configuration.
2. The agent loop runs, with Claude deciding which tools your message calls for.
3. Tools run. File writes and bash commands execute in the sandbox, while web search and web fetch execute outside it.
4. Events stream to your application as the agent works.
5. The agent goes idle and emits `session.status_idle` once nothing is left to do.

Provisioning comes first, so include that stage when you trace where the time goes.